Rafael, a backend developer at a hotel booking firm, has to change a single setting on the key-service entry his company registered with its Claude organization. He worries that sending only that one value will wipe out everything else in the entry.

It won't. The entry is an external key config, and the Update External Key endpoint in the Claude API's beta reference performs a partial update:

```
POST /v1/organizations/external_keys/{external_key_id}
```

Omitted fields are left unchanged. Rafael therefore sends just the field he wants to alter, with the config's ID in place of `{external_key_id}`, and the fields he leaves out keep their current values. He does not need to resend the whole config. The method is `POST`; `GET` on the same path retrieves the config and `DELETE` deletes it.